File paths in prompts for the Claude API's text editor tool (`str_replace_based_edit_tool`) should be specified clearly when needed. The advice applies with extra force if the work involves multiple files or files located in different directories. As an illustration, "Can you check my utils/helpers.py file for any performance issues?" is a better prompt than "Review my helper file".